Everything looks finished on Samuel's side: GitHub is connected and Claude's app is installed on his personal account. Yet the repository for his thesis analysis scripts still isn't in the list when he tries to give Claude a stream of cleanup tasks.

Samuel is setting up a project in Claude Code. Projects, in public beta on Pro, Max, Ultra, Team, and Enterprise plans, are ongoing conversations where Claude starts a thread per task, and the Claude GitHub App has to be granted each repository a project uses. When a repository is still missing from the list after setup, check the app's installation on GitHub. For a personal account like Samuel's, that page is github.com/settings/installations. He opens the Claude GitHub App's installation there and confirms that the thesis repository is listed under **Repository access**.